**Q: I believe that when the `breaking-changes` job misses something in Anthropic's Terraform provider, the new tooling check can land in a later PR. Correct?**

Correct. REVIEW.md in anthropics/terraform-provider-anthropic says the check can come in the same pull request or in a follow-up. What the reviewer asks for has two parts: the check itself, added to `tools/tfcompat` (the tool behind CI's `breaking-changes` job), and a row in its mutation table, `tfcompattest/toy_test.go`, showing that the class of break is now caught. The timing is flexible, but the fix for the break does not count as complete until `tools/tfcompat` catches it too. This applies to classes the job is able to see; for ones that happen while talking to the API, the reviewer requests a provider test.